An airport kiosk chain sells chargers and earbuds alongside prepaid data plans. Its developer wants to see one sample for ordinary goods and another for plans before designing anything.

Claude for commerce, an open-source blueprint for shopping and merchant agents on Claude, has both, each running over fictional data.

In the retail example, the storefront runs search, comparison, plans, cart, checkout, and memory over the built-in components. Its merchant portal shows the daily digest, staged restocks and listing fixes, and the analysis delegate (an optional runner of read-only queries) over a SQL view.

In the telecom example, customers get account context and a plan matrix. Merchants see plan mix and price moves that state the lines affected.

Retail is the model for the chargers and telecom for the data plans. Both are reference code to fork and adapt.